**Long input or long output: which side should I trim to get faster Claude API responses?**

Trim both. Claude has to process the tokens in your prompt and generate the tokens in its reply, and the fewer there are on either side, the faster the response will be.

The condition is that performance stays high. On the input side, cut redundant information while keeping the intent clear. On the output side, ask Claude directly to be concise. After each cut, check whether the answers still meet your standard. Prompt clarity, output quality and token count have to be balanced against each other, and finding the right point for your application might take some experimentation.